The Claude Code Security Reviewer documentation lists "Start with defaults" as its first best practice for custom false positive filtering instructions. It recommends beginning with the action's default instructions and modifying them based on the false positives a team actually encounters. A false positive here is a reported finding that is not a real vulnerability. The reviewer is a GitHub Action in the repository anthropics/claude-code-security-review.